**A session that can't search but can be found**

Some sessions in Claude Desktop on third-party (3P) give Claude no search of the user's other chats and tasks, and if the session is a task, no list of tasks either from version 20.10192.0 onward. The limit doesn't hide the session itself: a search run from a different chat or task can still turn it up. Sessions that behave this way are tasks and chats without memory.